A team running a build agent on Claude Managed Agents wants a person to sign off on shell commands without forcing sign-off on each file read or edit. The toolset-wide default stays on `auto`, the server-evaluated policy, which may still pause an individual call. One `configs` entry then moves only `bash` to `always_ask`, overriding `default_config` in `agent_toolset_20260401`. This version also disables the web tools.

```json
{
  "type": "agent_toolset_20260401",
  "default_config": { "enabled": true, "permission_policy": { "type": "auto" } },
  "configs": [
    { "name": "bash", "permission_policy": { "type": "always_ask" } },
    { "name": "web_fetch", "enabled": false },
    { "name": "web_search", "enabled": false }
  ]
}
```